When should the "Start writing" button light up for a newly added furniture retailer? A product-description generator currently enables it on a fixed timer after signup, with no real signal that the retailer is cleared to send requests.

The signal is the status on the retailer's user profile, the per-customer record used by Enterprise Frontier Safeguards (EFS), in beta (Preview on Google Cloud). Before sending requests through Claude Models on Google Cloud (Google managed), the platform retrieves the profile, shown here in Python:

```python
import anthropic

profile_id = "uprof_011CZkZCu8hGbp5mYRQgUmz9"

client = anthropic.Anthropic()

profile = client.user_profiles.retrieve(profile_id)

print(profile.programs)
```

The field to read is `programs.efs.status`, spelled `Programs.Efs.Status` in C# and Go. A value of `active` means requests can begin. With `pending`, the platform checks again later. If it reads `rejected`, that retailer can't use EFS.